Passing a value in code at the moment the client is initialized is one choice, and storing it in the `ANTHROPIC_API_KEY` environment variable is the other. The evaluation output of the Claude Cookbook's retrieval augmented generation (RAG) guide, dated July 2, 2024, lists these as the two methods by which an Anthropic SDK client receives its Anthropic API key.